**Q: What do I put in `allowed_callers` on a Claude API tool, and what happens if I never set it? Is it one choice or several?**

It's an array, so you can combine values:

- `"direct"` means the model can call the tool directly in a `tool_use` block.
- `"code_execution_20260120"` means code running inside a `code_execution_20260120` or later sandbox can call the tool.

Leaving the property out gives you the default, `"direct"`. To permit both routes on a user-defined tool, list both values:

```json
{
  "allowed_callers": ["direct", "code_execution_20260120"]
}
```

Some tools are more limited. The computer use and browser use toolsets accept only `["direct"]`, `mcp_toolset` and the wait tool don't support the property, and a user-defined tool with `strict: true` can't list a code execution caller.